**Section 5, Study Population, in the clinical-trial-protocol skill**

The clinical-trial-protocol skill in Anthropic's GitHub repository anthropics/healthcare includes a Step 2 subskill, Clinical Protocol Foundation (`references/02-protocol-foundation.md`). Among the parts it tells Claude to generate is Section 5, Study Population, described as critical and given a target of about 200 lines. Five subsections carry their own line targets: 5.1 Inclusion Criteria (100), 5.2 Exclusion Criteria (60), 5.3 Lifestyle Considerations (20), 5.4 Screen Failures (20) and 5.5 Strategies for Recruitment and Retention (30).